Type hints are mandatory on every function in the codebase of a parking permit chatbot. A new engineer wants to add a function that sits between the app and each Claude request, and needs to know what to annotate and what to import.

That function is middleware in the Anthropic Python SDK. For the synchronous `Anthropic` client, three types describe it, and all three are imported straight from `anthropic`: `APIRequest` for the outgoing request, `CallNext` for the next handler that the request is forwarded to, and `APIResponse` for what comes back. `Any` comes from `typing`.

```python
from typing import Any

from anthropic import Anthropic, APIRequest, APIResponse, CallNext


def permit_middleware(request: APIRequest, call_next: CallNext) -> APIResponse[Any]:
    return call_next(request)


client = Anthropic(middleware=[permit_middleware])
```

These hints apply to synchronous code. `AsyncAnthropic` accepts only async middleware, which uses `AsyncCallNext` and `AsyncAPIResponse`.